# Comparing ways to adjust Claude Code's behavior in `-p` mode

A non-interactive Claude Code run (`claude -p`) can be adjusted through system prompt flags or through built-in slash commands.

| Control | Kind | Effect |
| - | - | - |
| `--append-system-prompt` | flag | Adds your instructions and keeps Claude Code's default behavior |
| `--system-prompt` | flag | Fully replaces the default prompt; the run also starts without the git status snapshot |
| `/output-style <style>` | command | Switches output styles; needs Claude Code v2.1.269 or later |
| `/output-style` | command | Lists output styles; same version requirement |
| `/config key=value` | command | Changes a setting |

**Adding a role.** When Claude should take on a specialty but otherwise act as Claude Code normally does, append to the prompt. A script named `review.sh` can turn a pull request diff into a security review:

```bash
gh pr diff "$1" | claude -p \
  --append-system-prompt "You are a security engineer. Review for vulnerabilities." \
  --output-format json
```

Calling `bash review.sh 123` reviews the diff of PR 123. The output is JSON, and its `result` field holds the review text.

**Starting from your own prompt.** Use `--system-prompt` when the default prompt should be replaced rather than extended, and expect the git status snapshot to be absent at the start of that run.

**Changing a setting.** In `-p` mode, `/config` takes a `key=value` argument, as in `/config verbose=true`.

**Changing the output style.** On v2.1.269 or later, send `/output-style` alone to see the available styles, then `/output-style <style>` to switch to one.